The Anthropic SDK for Java is the library that gives Java applications access to the Claude API. An SDK, or software development kit, is code that a project adds as a dependency. With this one installed, a Java program creates an `AnthropicClient`, builds a request as a `MessageCreateParams` object and receives the reply as a `Message`. It runs on Java 8 or later, and its full documentation is at platform.claude.com/docs/en/api/sdks/java.